Roles for Claude Models on Google Cloud (Anthropic managed) are granted on a project, and each project has its own Anthropic organization, so it matters which project you name in a command. Someone who works across several Google Cloud projects can ask the gcloud CLI which one it's using at the moment before granting a role or enabling services. The command that reports it is:

```bash
gcloud config get-value project
```